Responding to incidents in natural language is one of the jobs that Claude can take on when it is connected to Better Stack data. Four tool names that deal with incidents are `create_incident`, `create_incident_comment`, `acknowledge_incident` and `available_incident_escalation_policies`. All four appear in the tool list of the Better Stack plugin for Claude, found in the Claude plugin marketplace.